**Demo privacy, response language, file picker and read limits in Claude Code**

Anyone streaming or recording a Claude Code session can hide their email and organization from the UI with the `IS_DEMO` environment variable. Overriding the default token limit for file reads takes `CLAUDE_CODE_FILE_READ_MAX_OUTPUT_TOKENS`. Per-project control of how the @-mention file picker behaves comes from `respectGitignore` in `settings.json`. Choosing the language of Claude's responses is handled by the `language` setting, as in `language: "japanese"`. All four date from version 2.1.0.